**Who decides how much Claude reasons before answering**

On Claude Platform, either Claude or the developer can determine how much reasoning goes into the thinking blocks that precede an answer. Leaving the choice to Claude, so that it judges for every request whether thinking is needed and at what length, is called adaptive thinking. Fixing a token amount by hand on every request through `budget_tokens` is called extended thinking. A reply with no thinking beforehand comes from turning off thinking, which is possible only where the model permits it.